A search box in a translation bureau's activity browser lets staff type part of a document name to find the related Claude upload events. It returns nothing, even for uploads from long ago, and the developer suspects a parsing bug.

The parser is fine; the names are not in the data. Compliance API Activity Feed entries about a file, project document, or artifact do not include its name or title. As of September 24, 2026, the `filename` and `title` fields on these activities always take one of three forms: `null`, an empty string, or no field at all. The same holds for activities recorded before that date, which is why old uploads are also nameless.

The browser should treat all three forms as "no name" and index on identifiers such as `claude_file_id`. Names have to be fetched separately from the metadata endpoints for files and artifacts.